**One project or one value per request**

The project tag endpoints of the Claude Admin API (beta) work in single units: a request names one project or adds one value. Every such request counts toward the organization's Admin API rate limit. A bulk job therefore grows in request count with the number of projects and values involved, and its plan has to leave room for that limit.